**A system card shared by Claude Mythos 5.1 and Claude Fable 5.1**

Anthropic's system card at https://www.anthropic.com/claude-fable-5-1-mythos-5-1-system-card names two models in its address and covers both of them: Claude Fable 5.1 and Claude Mythos 5.1. A system card here is the document that holds a model's safety evaluations and deployment decisions. Claude Mythos 5.1 (`claude-mythos-5-1` on the Claude API) is the same model as Claude Fable 5.1, with the same specifications and pricing, but it is available only to organizations verified through Anthropic's verification programs, such as the Cyber Verification Program.